**Is the gap between webhook retries in Claude Managed Agents a fixed number I can plan around? My deploys take about a minute.**

No fixed interval exists. Managed Agents webhooks (in beta) are retried with jittered exponential backoff, and the wait falls between 5 and 120 seconds. The count is the firm limit: each event gets at most three delivery attempts in total per endpoint, the first one included. A one-minute outage could therefore use them all up, depending on the waits.

All attempts carry an identical `event.id`, so you can recognize a repeat. One exception applies: a response that triggers auto-disable, such as a `3xx` redirect, gets no retry at all.